On her laptop, a podcast producer is prototyping a TypeScript tool that turns transcripts into show notes with Claude. Her first draft has the secret key typed straight into the file as a string, and she has to remember to delete it before sharing the code.

The Claude API TypeScript SDK removes that chore when the client is constructed with no arguments:

```typescript
import Anthropic from "@anthropic-ai/sdk";

const client = new Anthropic();
```

Built this way, the client resolves credentials from the environment. It can use the `ANTHROPIC_API_KEY` variable, or the `ANTHROPIC_AUTH_TOKEN` variable, or a profile created by `ant auth login`. She sets up one of the three on her machine and drops the string from the file. For local development, the no-argument form is preferred over hardcoding a key.